# Output speed across Claude 5.5 models

Three measures describe the latency of a Claude API call. Time to first token (TTFT) is the wait before any response appears, time to last token (TTLT) is the wait for the complete response, and output tokens per second (OTPS) is the generation rate in between. Smaller models such as Sonnet and Haiku usually have a higher OTPS than Opus. That advantage shortens tasks whose time goes mostly to writing output, as opposed to the fixed cost that every call carries.

OTPS can be estimated from logged calls. Fit each call's duration against the number of output tokens it produced. The added time per added token yields the OTPS, and the leftover is a fixed per-call time, roughly TTFT plus network time.

The Claude Cookbook's latency measurements, published November 2, 2026, used this method on a claim-deciding agent, with all three models at medium effort, adaptive thinking and standard speed:

| Model | Output tokens per second | Output tokens per task |
|---|---|---|
| Opus 5.5 | 153 | 856 |
| Sonnet 5.5 | 236 | 870 |
| Haiku 5.5 | 581 | 2,492 |

Haiku 5.5 was the fastest writer in the lineup, at 581 tokens a second. The right-hand column shows why that rate doesn't settle which model finishes first. Haiku 5.5 produced 2,492 tokens for work that Sonnet 5.5 did in 870 and Opus 5.5 in 856. A task's duration depends on both the rate and the token count, so a smaller model can emit tokens faster without being more efficient. Latency changes with service conditions, and these figures may not replicate from run to run.